One naming convention covers creating, reading and updating a tool loop in the Claude API's PHP SDK: camelCase. A developer used to `max_tokens` and `max_iterations` from the Python or Ruby runners writes `maxTokens` and `maxIterations` in PHP. These appear first as named parameters of `$client->beta->messages->toolRunner(...)`, the entry point to the beta tool runner that automates tool calls. They appear again as array keys, such as `'maxTokens'`, with `getParams()` and `setMessagesParams()`.

```php
$runner = $client->beta->messages->toolRunner(
    maxTokens: 1024,
    messages: [['role' => 'user', 'content' => 'Describe the weather in Boston.']],
    model: Model::CLAUDE_OPUS_5_6,
    tools: [$getWeather],
    maxIterations: 10,
);

$current = $runner->getParams()['maxTokens'];
```